# A clean stop of mcpdod

A clean stop of `mcpdod`, the connection daemon of the MCP Inspector's mcpdo tool (v2), does four things. The daemon refuses new work, allows in-flight requests a short grace period, closes every connection it holds, and removes its socket, token file and lock. Those files are `mcpdod.sock` (Unix only), `mcpdod.token` and `mcpdod.lock` in the daemon directory.